**Limits on the `--web` URL**

The address that `ant beta:sessions connect --web` prints for a Claude Managed Agents session's browser viewer has two limits: it opens one time only, and that must happen within 2 minutes of printing. After it has been opened, the same tab can be reloaded. To get the viewer anywhere else, run the command again for a new URL. The command requires `ant` CLI 1.32.0 or later.